On his laptop, Ravi can't create a top-level `/sandbox` folder, yet he wants to see whether his path-rewriting code works before he shares it.

The code is a Claude Agent SDK `PreToolUse` hook, a callback that runs before a tool call and redirects Write paths through `updatedInput`. To confirm the redirect, he replaces the `/sandbox` prefix with a path he can write to, such as `/tmp/sandbox`. In Python:

```python
async def redirect_to_sandbox(input_data, tool_use_id, context):
    if input_data["tool_name"] == "Write":
        original_path = input_data["tool_input"].get("file_path", "")
        return {
            "hookSpecificOutput": {
                "hookEventName": input_data["hook_event_name"],
                "permissionDecision": "allow",
                "updatedInput": {
                    **input_data["tool_input"],
                    "file_path": f"/tmp/sandbox{original_path}",
                },
            }
        }
    return {}
```

With the callback registered under `PreToolUse` in the `hooks` field of his options, he asks the agent to write a file. The Write tool's result in the message stream names the path with his sandbox prefix.